**Worked Example: Trying the Sample Case**

A reviewer at a payer organization wants to see the prior-auth-review-skill, from Anthropic's anthropics/healthcare repository, at work before supplying her own prior authorization documents.

Once started, the skill lists the PDFs that it needs: a request form with member info, requested service and provider details; clinical notes or H&P (history and physical); diagnostic imaging reports; and laboratory results. Supporting items such as pulmonary function tests or specialist consults are optional. She may choose (A) and provide paths to her own files, or (B) and load a pre-configured case. She enters B, and five files load from `assets/sample/`:

```
01_Prior_Auth_Request_Form.pdf
02_Clinical_Notes_H_and_P.pdf
03_CT_Chest_Report.pdf
04_Laboratory_Results.pdf
05_Pulmonary_Function_Tests.pdf
```

These files carry the demo NPI `1234567890` and the sample member ID `1EG4-TE5-MK72`. Together the two values trigger demo mode, so the lookup through the NPI MCP connector is skipped for this sample provider alone. The ICD-10 validation of diagnosis codes and the CMS Coverage policy search execute normally.

During the run, the SKILL.md directs Claude to open the files of the two subskills only at the point where they are needed, rather than reading the whole skill at startup.

Afterward the reviewer wants the decision logic to match her organization's practice. The file to edit is `references/rubric.md`. There she finds the matrix of STRICT vs LENIENT enforcement, the decision logic flow with pseudocode, rules on override authority, and examples for lenient, strict compliance and auto-approval modes.